The Anthropic Console's evaluation tools let users check their prompts against real-world scenarios. Two features support this: automatic generation of test cases and side-by-side comparison of outputs. According to Anthropic, users can run test suites, grade the quality of the model's responses, and make data-driven decisions about which prompts to deploy.